# Four mistaken assumptions about Compliance API local transcripts

Engineers new to `GET /v1/compliance/apps/sessions/local/{session_id}/messages` tend to bring a few wrong expectations. This endpoint returns transcripts of local sessions, those that run on users' machines in products such as Cowork and Claude Code. It is limited to Claude Enterprise organizations, and coverage of some products is in beta.

**"Secrets are scrubbed before I receive the data."**
They are not. The transcript is rebuilt from captured Claude API calls and contains user prompts, assistant text, tool calls, and the text parts of tool results as they were sent, apart from size truncation. URLs, credentials, and personal data pass through unmasked. Handle every transcript as sensitive.

**"Every user-role message was typed by the user."**
Project instruction files such as `CLAUDE.md` show up as ordinary user-role content. Skill content does too, when the client sends it as message content, and nothing distinguishes it from other user text.

**"A connector call shows me everything the connector handled."**
Connector text that was kept in a file is not returned with the call. In that case the call's `input` carries only a reference to the file, and a saved result carries only the file's path plus a short preview.

**"`email_address` is `null`, so this account was deleted."**
On the messages endpoint, `session.user.email_address` is always `null`, because this endpoint does not resolve email addresses. It says nothing about whether the account exists. Take `user.id` and join it against the local session list endpoint, or call the retrieve endpoint:

```bash
curl --fail-with-body -sS \
  "https://api.anthropic.com/v1/compliance/apps/sessions/local/$SESSION_ID" \
  -H "x-api-key: $ANTHROPIC_COMPLIANCE_ACCESS_KEY" \
  -H "anthropic-version: 2026-10-21"
```